**Q: My MCP server defines a bunch of tools, but Claude Code seems to be missing a few of them. Is there anywhere I can see what got dropped?**

Run `/mcp` in Claude Code. Version 2.1.323, released November 12, 2026, improved that command to show how many of a server's tools were left out because the API would reject their input schema, along with the reason. If your missing tools were dropped over their schemas, `/mcp` gives you both the count and the explanation, which shows what to fix in the server's tool definitions. Use `claude --version` to check that you are on 2.1.323 or later.